**I repurpose content with Claude every week and keep re-uploading the same brand guidelines. Is there a better setup?**

Use a Project in Claude.ai for ongoing work like this. Create one with a name such as "Content Production" and set up two parts:

- **Project Knowledge:** add your brand guidelines, past examples and platform best practices here.
- **Project instructions:** describe how to maintain your brand voice, for instance "casual but expert, specific not generic".

With the reference material and the voice instructions held in the Project, each repurposing task that you run there goes faster and comes out more on-brand.